Yuki's job runner records the cost of an agent task from the first final-looking message it sees and then stops listening. Some tasks launch a build in the background, and she wonders whether stopping there is safe.

It isn't always. A Claude Agent SDK `query()` call normally produces one `result` message at the end, but two cases produce more. In streaming input mode, one call carries multiple user turns, and each turn emits its own `result` message. In single message input mode, background work still running after the final turn, such as a background command or a subagent, can add a further `result` message. Yuki's builds match the second case. Her runner, in TypeScript or Python, should keep reading the message stream to its end and take the last nonzero `total_cost_usd`, treating that value as a client-side estimate.